A karaoke app's backend contains a hand-kept lookup table of model-and-platform pairs, meant to say where request monitoring is allowed. Every time the team tries another Claude model for song suggestions, someone has to guess at a new row.

For OpenTelemetry tracing, the model column can go. OpenTelemetry is a vendor-neutral standard that records a request as a trace, with a span for each step. No platform that supports it restricts it to a subset of models: wherever the Messages API or Managed Agents is listed, it is available for all models.

Only platform and API still matter. The Messages API is covered on the Claude API, Claude Platform on AWS, Amazon Bedrock, Amazon Bedrock (bedrock-runtime), Microsoft Foundry and both Claude Models on Google Cloud offerings (Anthropic managed and Google managed). Managed Agents is listed on the Claude API, Claude Platform on AWS and Claude Models on Google Cloud (Anthropic managed).